Not every row in Claude Code agent view (research preview, opened with `claude agents`) is a conversation with Claude. Some rows show the latest line a command printed as their status, call no model, and pass their output to no session, because a command is running there in Claude's place. These are background shell jobs, each backed by a PTY. You create one by typing `!` first in agent view's dispatch input, or from the shell with `--bg` and `--exec`:

```bash
claude --bg --exec 'pytest -x'
```